**The block message doesn't match the runbook**

Lars maintains two Claude apps gateway deployments, one per subsidiary. Developers send screenshots of the spend-limit error, and the wording differs between them, so he suspects a misconfiguration.

The wording depends on the version running on the gateway server. From v2.1.319, the message for a cap above `"0"` gives the UTC reset date, such as `spend limit reached · resets Dec 1`. Before v2.1.319, it named the period and reset time:

```text
spend limit reached (daily; resets 2026-08-08 00:00 UTC)
```

Before v2.1.225, it was just `spend limit reached`, with no period, no reset time, and no `retry-after` header, the response header that gives the seconds until the cap's period ends. Lars should check each gateway server's version, and any tooling that reads `retry-after` needs a server on v2.1.225 or later.